Reviewing a pull request for a car-wash chain's review-reply bot, a senior engineer sees `500` as the agent's spending cap and comments, "Five hundred dollars per run? And why is it in quotes?" The author meant five dollars.

The author has it right. In a Claude Managed Agents (beta) session budget, `max_list_cost.amount` counts whole US cents. The value `"500"` caps the session at $5, and `"125"` caps it at $1.25. The quotes are deliberate too: the API takes a string instead of a number so that no floating-point rounding is ever applied.

The `budget` object for the $5 cap, passed at session creation, reads:

```json
{"type": "limit", "max_list_cost": {"amount": "500", "currency": "USD"}}
```

Had the reviewer "fixed" it to `"5"`, the session's cap would have been five cents.